An agent resource in the Anthropic Terraform provider takes its deployments with it when it goes: destroying or replacing the agent permanently archives every one of them. The Terraform plan doesn't show this effect. Pointing the deployments at a new agent in the same apply doesn't save them, because Terraform's default is to destroy the old agent first.